**Everything else in my Managed Agents Java code goes through `client.beta()`, so I figured the download does as well, saved under the file's own name. Anything wrong with that plan?**

Change both parts. In the Anthropic Java SDK, listing a session's files uses `client.beta().files()`, but the download uses `client.files()`. As for the name, `entry.filename()` was chosen by the agent or by whoever uploaded the file, so save under the file ID instead:

```java
var outDir = Files.createDirectories(Path.of("session_files", session.id()));
for (var entry : page.autoPager()) {
    if (!entry.downloadable().orElse(false)) continue;
    try (var download = client.files().download(entry.id())) {
        Files.copy(download.body(), outDir.resolve(entry.id()), StandardCopyOption.REPLACE_EXISTING);
    }
}
```

Here `page` is the result of `client.beta().files().list(...)` with `scopeId(session.id())` and `addBeta("managed-agents-2026-04-01")`. `Files`, `Path` and `StandardCopyOption` come from `java.nio.file`. The try-with-resources block closes each download once its body is copied.